**Q: My assumption is that the launch-your-agent skill has Claude design each founder's agent configuration from a blank page. Is that how it works?**

Not when a cookbook already fits. The skill's example bank instructs Claude that if a founder's problem resembles one of the official Claude Managed Agents cookbooks, it should lift that cookbook's config shape, meaning its tools, resources and event flow, "rather than inventing one." The cookbook link then goes into NEXT-DIRECTIONS.md as the founder's "go deeper" reading. Examples also come in earlier: when the skill's interview opens, Claude is told to offer the 2–3 closest archetypes, which are typical agent patterns, as concrete illustrations of what an agent can be.